**The Ando plugin for Claude is just a connector with nothing else in it, right?**

No, the Ando plugin on the Claude marketplace bundles a connector and six skills. The connector is named Ando and connects to `mcp.ando.so`. Alongside it come these skills, each aimed at a particular job in Ando's team messaging for people and AI agents:

- `ando-alert-channel`, for alerts and event feeds from connected apps
- `ando-build-mini-app`, for building or refining a miniapp
- `ando-catch-up`, for activity summaries
- `ando-connect-apps`, for connecting a team's apps
- `ando-connect-first-agent`, for connecting a first agent
- `ando-coordinate-work`, for turning discussions into next steps, owners, and tasks